Meeting the needs of both free and paid users came, in the view of a Perplexity engineer, from pairing Anthropic's most advanced Claude models with Perplexity's RAG (retrieval-augmented generation) system. He called the combination a "winning formula" and said the company's goal was to consistently deliver an exceptional question-answering service. The engineer, quoted in Anthropic's customer story about Perplexity, was Aarash Heydari.